The CSV that Claude built for a ferry operator's timetable analyst needs to land in a reporting folder. A developer has working curl for the analyst's uploads and wonders what changes for a file the assistant produced.

One path segment changes. In the Compliance API for Claude Enterprise, an ID from a message's `files` array downloads from `https://api.anthropic.com/v1/compliance/apps/chats/files/{id}/content`. An ID from `generated_files`, the files the assistant created through tool use, takes `generated-files` in place of `files`:

```bash
curl --fail-with-body -sS \
  "https://api.anthropic.com/v1/compliance/apps/chats/generated-files/claude_gen_file_01TbR8wAcCeFhJkLnPqStUvX/content" \
  -H "x-api-key: $ANTHROPIC_COMPLIANCE_ACCESS_KEY" \
  -H "anthropic-version: 2026-10-21" \
  --output "requirements_summary.csv"
```

The `x-api-key` header carries a Compliance Access Key with the `read:compliance_user_data` scope, and the version header is `anthropic-version: 2026-10-21`. An Admin API key gets 403 Forbidden on these endpoints. The array that held the ID decides the path, whatever the ID's prefix.